`add-variations` is one of the six skills in the Claude marketplace plugin Variations & Personalization for Etsy. It adds variations to an Etsy listing, which are product options such as size, colour, material or style, and it sets a price and a stock for each combination of those options. The skill is used when a seller wants to add options, sizes, colours or different prices.